In-house users of Anthropic's corporate-legal plugin (claude-for-legal repository) have matter workspaces, the per-matter folders, disabled by default, so practice-level context applies. Where `## Matter workspaces` in the practice-level CLAUDE.md is enabled but no matter is active, the user is asked to run `/corporate-legal:matter-workspace switch <slug>` or say `practice-level`. With a matter active, its `matter.md` supplies context and overrides, outputs go to that matter's folder, and other matters' files stay unread unless `Cross-matter context` is `on`. These rules are written into the deal-team-summary skill, which drafts diligence briefs.